Summarizing old conversation turns takes generation time, and in a long Claude API session that time can land on a user or on a background request. It lands on the user when summarization fires at a token threshold, since the crossing request has to finish the summary first. It stays off the user's path when the application asks for the summary in a separate background request before room runs out. That second approach is the on-demand form of compaction, usable where it is offered. Either form changes what the model sees, so check recall on an eval.